**Which release of Zoom's web SDK was the Zoom plugin's `zoom-meeting-sdk-web` skill written against?**

The skill states its documentation version as "Based on Zoom Web Meeting SDK v3.11+". That skill, titled Zoom Meeting SDK (Web), belongs to the partner-built Zoom plugin in Anthropic's knowledge-work-plugins repository. It covers embedding Zoom meeting capabilities in web applications through two integration options, the full-page Client View and the embeddable Component View. So the baseline that the skill names for its guidance and code is version 3.11 and later of the Zoom Web Meeting SDK.